pdftotext is a command-line tool from poppler-utils that writes a PDF's text to a text file. The research-agent `pdf` skill in anthropics/claude-agent-sdk-demos shows three forms of it: the plain command with input and output names, the `-layout` flag for preserving layout, and the `-f` and `-l` flags for limiting extraction to a page range, where `-f 1 -l 5` selects pages 1-5.

```bash
# Extract text
pdftotext input.pdf output.txt

# Extract text preserving layout
pdftotext -layout input.pdf output.txt

# Extract specific pages
pdftotext -f 1 -l 5 input.pdf output.txt  # Pages 1-5
```